**Q: We have a native app, and I'd love a button in our MCP App that jumps straight into it from Claude. Can that kind of link be allowlisted too?**

Yes, if your connector is published in the Connectors Directory. Add your custom URI scheme to the listing's **Allowed link URIs** field, written either as `example-app` or `example-app:`. The entry matches any URL with the scheme `example-app:`, typically a deep link into your native mobile or desktop app, such as `example-app://open/project/123`. The exception is Claude Desktop, which doesn't open these custom-scheme links. The scheme has to be one your application registers and owns, and the `ui/open-link` request your MCP App sends must follow a real user gesture to skip the confirmation modal.